Lukas is wiring up an automated job that retires unused Plugins for his engineering firm's Claude Enterprise organization. He has several keys lying around and asks his administrator which one the job should carry.

For the Plugins API's Delete Plugin endpoint, `DELETE /v1/organizations/plugins/{plugin_id}`, the accepted credential is an Admin API key that has the `write:plugins` scope. Both parts count: it must be an Admin API key, and the scope must be on it. Lukas puts that key in an environment variable and sends it as a bearer token:

```bash
curl https://api.anthropic.com/v1/organizations/plugins/$PLUGIN_ID \
    -X DELETE \
    -H 'anthropic-version: 2026-10-21' \
    -H "Authorization: Bearer $ANTHROPIC_API_KEY"
```

Here `ANTHROPIC_API_KEY` holds the Admin API key with `write:plugins`. The request permanently deletes the Plugin and all its versions.